A developer at a small charity is setting up the organization's first Rill project and has three chores before any dashboard exists: hooking up the data, adjusting settings that apply to the whole project, and choosing how it all looks. The Rill plugin in the Claude marketplace includes a skill for each chore. Connector configuration belongs to rill-connector. Project-level settings belong to rill-rillyaml. Theming belongs to rill-theme. These three sit among the plugin's eight specialized skills for Rill, a code-first business intelligence tool whose projects are made of YAML and SQL resources, with connectors and themes among its resource types. She does not need to pick a skill by hand, because the skills load automatically when she works on Rill project files, though she can also invoke them directly with a prompt.